**The `slack_channel` source**

`slack_channel` is a nested attribute found under the per-setting `sources` entries of `anthropic_beta_claude_tag_slack_workspace`, the Anthropic Terraform provider's resource for a connected Slack workspace. The provider is in public beta. The `slack_channel` schema has exactly one attribute, `slack_channel_id`, a read-only string holding the channel's identifier. That identifier starts with `slch_`. Under the instructions and model entries, the full paths are:

```text
sources.instructions.slack_channel.slack_channel_id
sources.model.slack_channel.slack_channel_id
```